Dispatchers at a courier company let Claude reassign vans. The Go backend scans each reply and acts on anything that looks like a function request, whatever caused the reply to end.

That check is too loose for a manual tool-use loop on the Claude Messages API. Any stop other than `tool_use` can cut a tool call off, as `max_tokens` can. With the Claude Go SDK, run tools only when `resp.StopReason` equals `anthropic.StopReasonToolUse`. Handle `pause_turn` first, since it means a server-side tool hit its iteration limit and the request should be re-sent. Then leave the loop on every other stop reason.

```go
// pauses := 0 is declared before the for loop
messages = append(messages, resp.ToParam())

if resp.StopReason == anthropic.StopReasonPauseTurn {
    pauses++
    if pauses > 5 {
        log.Fatal("turn still paused after 5 resumes")
    }
    continue
}
pauses = 0

if resp.StopReason != anthropic.StopReasonToolUse {
    break
}
// run the requested tools here
```